An assessment, unlike a pitch, is written to evaluate a company and not to promote it. An internal team deciding whether to acquire a target receives that kind of document from the tear-sheet skill in the S&P Global plugin, so the writing is meant to stay analytical and evaluative and to avoid a promotional voice. This tone rule is one of the formatting notes in the skill's Corporate Development (Corp Dev) tear sheet template.